All the sample chats in a furniture retailer's support prompt are variations on "Where is my order?" Real customers also ask about showroom times, sofa fabrics and custom pricing, and the developer wants a model for spreading her examples out.

The Acme Insurance example in Anthropic's customer support guide for Claude gives each of its five samples a different task:

1. It declines commercial insurance, which Acme doesn't offer.
2. It states the business hours.
3. It describes car insurance coverage.
4. It describes electric car insurance.
5. It starts a quote by asking for vehicle and driver details.

Samples guide Claude's responses and should represent the ideal customer interaction, and this set spans a refusal, a quick fact, two product explanations and the start of a quote. The retailer can mirror that mix by declining appliance requests, giving showroom hours, describing sofas, describing beds and beginning a custom price estimate.